**I keep seeing things like `~~chemical database` in the bio-research plugin's `start` skill. Those are placeholders rather than product names, right?**

Right. The `start` skill of the bio-research plugin, in Anthropic's anthropics/knowledge-work-plugins repository, refers to most tools by placeholders that begin with `~~`. Examples include `~~literature database`, `~~chemical database`, `~~journal access` and `~~scientific illustration`. Not every tool is written that way: ClinicalTrials.gov appears under its own name. A note at the top of the skill says where to look when a placeholder is unclear: "If you see unfamiliar placeholders or need to check which tools are connected, see [CONNECTORS.md]."